Payment links at Mollie have a create tool, a get tool and an aggregate tool that AI agents can use. The exact names are `CreatePaymentLink` and `GetPaymentLink`, both singular, and `AggregatePaymentLinks`, which is plural. These three appear in the tool list of the Mollie MCP server on the Mollie plugin page in the Claude marketplace on claude.com.